Scrolling back through her shell history, a developer at a car-rental company notices a missing line. She ran an `ant beta:worker` command for the fleet-inspection agents with `--profile cma-server`, but never exported the address of the company's self-hosted Claude Managed Agents server.

`ant beta:worker` commands ignore `--profile`. With `ANTHROPIC_BASE_URL` unset, a request can go to `api.anthropic.com`, carrying any key it contains. If the worker sent its environment key there, the remedy is to replace that key. Creating keys for environments is something the `admin` role and the server API key can do, while the `developer` and `user` roles only list environments, read them, and run sessions in them. A developer with either of those roles therefore involves an administrator.

Before starting the worker again, she sets the variable to the URL used at login:

```bash
export ANTHROPIC_BASE_URL=https://cma.example.com
```